**Network tab credential masking in MCP Inspector v2**

The Network tab of MCP Inspector v2 masks credentials but does not remove them. The log keeps values exactly as they were sent. Credential headers and bodies are displayed as `••••••••`, and a **Reveal** toggle shows the real content. Masking therefore affects only what appears on screen: the underlying credential is still present in the log and is one toggle away for anyone using that tab.